How much activity one connector saw on one day can be read separately for each product in the Claude platform's organization Analytics API. In Cowork, that connector's metrics are given by `AnalyticsConnectorCoworkMetrics`. For Claude Code, the matching object is `AnalyticsConnectorClaudeCodeMetrics`. The Claude.ai figures for the same single connector and day sit in the object with "Chat" in its name, `AnalyticsConnectorChatMetrics`.